**Lecture notes: reading the model catalog family by family**

Claude Models on Google Cloud (Google managed) is the offering that Google operates as part of Google Cloud's Agent Platform. Each model there has an Agent Platform API model ID, the string that an SDK caller passes as `model`. These notes cover four families.

*Fable and Mythos.* These two families run in parallel, with versions 5, 5.1 and 5.2. Fable's IDs are `claude-fable-5`, `claude-fable-5-1` and `claude-fable-5-2`. Mythos follows the same pattern with `claude-mythos-5`, `claude-mythos-5-1` and `claude-mythos-5-2`, but every one of the three Mythos versions carries a limited availability label. Claude Mythos Preview is a separate case: it is a research preview that the offering makes available to invited customers, and Anthropic describes it further on the Project Glasswing page at anthropic.com/glasswing.

*Opus.* Nine versions are listed. Six have plain IDs: `claude-opus-4-6`, `claude-opus-4-7`, `claude-opus-4-8`, `claude-opus-5`, `claude-opus-5-5` and `claude-opus-5-6`. The three oldest are deprecated, and their IDs end in `@` followed by a date:

| Deprecated model | ID |
| --- | --- |
| Claude Opus 4 | `claude-opus-4@20250514` |
| Claude Opus 4.1 | `claude-opus-4-1@20250805` |
| Claude Opus 4.5 | `claude-opus-4-5@20251101` |

*Haiku.* The list holds two entries, `claude-haiku-5-5` for Claude Haiku 5.5 and `claude-haiku-4-5@20251001` for Claude Haiku 4.5. The second entry breaks a tempting rule of thumb. Within Opus, a dated ID and a deprecated label always appear together, but Haiku 4.5 has a dated ID and no deprecated label. No other listed model has that combination.